**Agent Skills: The December 2025 Update**

A skill is a way to teach Claude, Anthropic's AI model, a repeatable workflow tailored to how a person works. Anthropic introduced skills in October, and on December 18, 2025 it followed with an update aimed at organizations and partners. The stated goal of that update was to make skills easier to deploy, discover and build, and it had three parts.

The first part was organization-wide management, which lets administrators handle skills for their whole organization rather than leaving every user to set them up individually.

The second part was a directory of skills built by partners. Anthropic described it as a growing collection, with skills from Notion, Canva, Figma, Atlassian and others, and made it available at claude.com/connectors.

The third part was an open standard. On the same date, Anthropic published Agent Skills as an open standard so that skills would work across AI platforms. It compared the goal to MCP: in Anthropic's view, skills should be portable across tools and platforms, so that one skill works the same way whether a person is using Claude or a different AI platform. Anthropic said that it had been collaborating with members of the ecosystem on the standard and that it was excited to see early adoption.

Taken together, the three changes address different audiences: administrators who roll skills out, users who look for ready-made ones, and the wider ecosystem of AI tools that might run them.